**Q: I just added the Sales plugin to Claude. It mentions "skills." What are those, and how do I run one?**

A skill in Claude is a saved set of instructions for one task. The Sales plugin comes with ready-made ones for call prep, call summaries, pipeline reviews and forecasts. Now that the plugin is added, you can use them in any chat: type `/` followed by the skill's name. To get a brief before an upcoming meeting, type:

```
/call-prep
```

To turn a transcript or your notes into follow-up material after a call, type:

```
/call-summary
```